**Q: I'm new to writing MCP servers in Python. How does Claude learn that the ID from one tool is supposed to go into another tool?**

The tool descriptions tell it. In a Python MCP (Model Context Protocol) server, the triple-quoted text in each `@mcp.tool()` function is that tool's description. Use it to say which tool returns the handle (the ID for a saved record) and which tool takes it as an input.

A room booking server's `create_event` tool has this description:

```python
"""Start planning an event. Returns an event_id."""
```

Its `add_room` tool has this one:

```python
"""Book a room for an event. Needs the event_id from create_event."""
```

Together, the two descriptions tell Claude that `event_id` comes from `create_event` and is an input to `add_room`.